**`/doctor` status icons and the `f` key in Claude Code**

`/doctor`, the Claude Code command that reports issues, received an improved layout in version 2.1.105 (April 13, 2026). The new layout included status icons. The release also added a shortcut within `/doctor`: pressing `f` had Claude fix the issues that the command had reported.